**People keep asking my agent questions about the same pile of documents, and the cost adds up. Is there a pattern for this on Claude Managed Agents?**

The knowledge wiki quickstart for Claude Managed Agents (beta) targets this case, and it works in two stages. It first distills the document corpus into a knowledge wiki, a step done once. Repeated questions are then answered from that wiki at a fraction of the cost.

The code is in the `anthropics/claude-quickstarts` GitHub repository, in the `managed-agents/knowledge-wiki` directory.